Six skills and one locally running piece make up what Claude receives for TouchDesigner work. Core conventions come from `td-general`, build plans from `td-build-planning`, CHOP chains from `td-chop-family`, a collaborative mode from `td-colab`, component design from `td-comp-architecture` and DAT operations from `td-dat-family`. The local piece is Tdmcp, which the listing marks as "Runs on your computer." Together these are the contents of the TouchDesigner plugin in the Claude plugin marketplace.